**Making Claude Code reject a plugin zip that has changed**

To have Claude Code refuse a plugin zip whose contents differ from the expected file, a marketplace maintainer records the archive's digest in the plugin's `marketplace.json` entry. The digest is 64 hex characters long, and either letter case works. It goes in the `sha256` field of the `archive` plugin source, next to the zip's `url`:

```json
{ "name": "formatter", "source": { "source": "archive", "url": "https://artifacts.example.com/formatter-2.0.0.zip", "sha256": "6bfa50e3d2e00c052b46abe51fff89346ac803e45771f76dcf6df1ab74cca5e1" } }
```